Download, as an operation of the Claude Files API, applies only to generated output: files that skills or the code execution tool created. Such files show `"downloadable": true` in their metadata, and no other file can be downloaded. Files that you uploaded fall outside it, and trying to download one returns a 400 error. In the Anthropic Python SDK you can inspect the metadata before attempting a download:

```python
file = client.files.retrieve_metadata(file_id)
print(file)
```